Claude Platform on AWS offers the Files API, Anthropic's feature for uploading a file once and referring to it later by `file_id`. Support on this platform extends to the Messages API and to Managed Agents alike. Neither pairing is limited to a subset of models, since each one is marked Available for all models on Claude Platform on AWS.